The `is_error` flag is how the Claude SDK tool runner (beta) tells Claude that a tool call failed. The runner is the helper that executes tools and manages the request/response cycle for you. When a tool throws, it catches the exception and, by default, sends Claude a tool result with `is_error: true`, so Claude can respond appropriately. The result contains the exception's message; in the Python SDK it contains the exception's type as well as its message. The full stack trace is not part of the result.